A volunteer who keeps an animal shelter's records in SQLite wants staff to type questions such as "which dogs arrived in March?" and get a working database query back. Her first attempt sends only the question to the model, which leaves it nothing to say what her tables and columns are called.

Her task is Text to SQL, turning a plain-language question into a structured SQL query. The Claude Cookbook guide "Text to SQL with Claude" (published September 23, 2024), written in Python for the Claude API with `claude-sonnet-5-5`, says a good prompt for it has three parts:

1. Clear instructions for what the model should do.
2. The user's query, in natural language.
3. The database's schema, meaning its tables and columns, so that Claude knows how to translate the question.

Her prompt already had the second part. She adds the instructions and the shelter's schema.